**Revoking when two apps share one integration**

*We put our main app and a spin-off under one Claude Console app integration. The spin-off looks compromised. I'd like to revoke now, keep the main app running, and switch things back on later. Does it work that way?*

No, on both counts. Revoking the app integration is the way to stop a compromised or retired app that uses App Attest with Claude for Foundation Models (beta Swift package, OS 27 betas), but it hits every bundle ID in the integration. Your main app loses access too. Tokens already issued are revoked, and devices can't request fresh ones.

Revocation is also permanent. To bring the main app back, create a new app integration and release an update that passes the new client ID to `.appAttest(clientID:)`.